**Five included trackers and three other options**

Five servers come included for one connector category of Anthropic's productivity plugin, more than for any of its other categories: ClickUp, monday.com, Atlassian (Jira/Confluence), Linear and Asana. Three more products, Wrike, Basecamp and Shortcut, are given as other options rather than included servers. The category in question, in the plugin published in the anthropics/knowledge-work-plugins repository, is project tracker, written in plugin files as the placeholder `~~project tracker`.